# Design Note: How Claude Tag's Agent Proxy Decides on Credentials

Claude Tag does its channel work in a per-thread sandbox that holds none of the credentials provisioned for its connectors. Those secrets stay in a credential store, where a saved value is never displayed again. The component that applies them is Agent Proxy, the network boundary between the sandbox and all outside systems. It evaluates outbound requests against admin-configured rules, then settles whether each one proceeds and what credential rides along. A credential is fetched only at the instant of injection and attached at the boundary, beyond the sandbox's reach. For Anthropic-hosted environments Anthropic runs this proxy, which is distinct from a self-hosted Agent Proxy that an organization operates inside its own network.

For requests other than GitHub API calls and git operations, the outcomes are:

| Destination | Outcome |
| :- | :- |
| A blocked domain applying to the channel, with no domain entry or connector at a narrower scope allowing it | Blocked |
| Covered by a credential's allowed websites, with no allowed domain taking priority (as one can over a federated connection) | Forwarded with that credential |
| An allowed domain for the channel, using a method and path its entry permits, matching no credential or outranking one | Forwarded with no credential |
| Permitted by the network access setting of the environment the scope's sessions run on, with no domain entry limiting the host | Forwarded with no credential |
| None of the above | Blocked |

Only the second row sends a secret. Allowing a host through a domain entry or through the environment's network access opens a path to it but supplies no credential.